**Errors from a disconnected customer, and a grace period**

Product descriptions stopped generating for one shop on an e-commerce listing tool. The logs show 403 responses, plus some 401s. The shop's owner disconnected by mistake, and the developer wants to keep the shop running until it reconnects.

These errors follow an unlink in Claude Platform OAuth Linked billing (beta), which ends the connection between the customer's Claude organization and their user profile. Afterward, a request that bills the customer is refused with `403 user_profile_billing_not_authorized`. If the request was sent with the customer's access token, it can fail with `401 authentication_error` instead, because the connection's OAuth tokens stop working. Error handling for an unlinked customer should allow for both.

Service can continue in the meantime. With `bill_to: "self"`, the tool serves the unlinked shop and the developer's organization pays the cost.